The same technique can be worthless on a brief agent run and valuable on an extended one. Anthropic saw this on August 19, 2026, when it tested Claude Sonnet 5 on a 20-issue triage job and on a long variant of it. On the shorter job, one context lifecycle lever changed nothing and another shaved off 7%, which falls inside the 10% band counted as no change. On the long variant those two levers cut cost by 39% and 32%. The first was the prune and the second was compaction.